No arguments need to be composed when a Claude Haiku 4.5 executor asks a stronger model for review through the Claude API's advisor tool (beta). The task, each tool call and each result travel to the advisor model automatically, and `advisor()` is invoked with no parameters. The executor is told so in the second paragraph of Anthropic's alternative system prompt for Haiku on mostly coding or write-task workloads, just after the opening line that asks it to consult a stronger reviewer with a view of the full conversation transcript.